**Q: Skills in Anthropic's knowledge-work engineering plugin: how many, what are they called, and do I have to trigger them?**

The engineering plugin in anthropics/knowledge-work-plugins includes six skills, and none needs a manual trigger. A skill here is domain knowledge that Claude uses automatically when it is relevant to the work at hand. The six are named `code-review`, `incident-response`, `system-design`, `tech-debt`, `testing-strategy` and `documentation`. This automatic use is what separates skills from the plugin's slash commands, such as `/review` or `/incident`, which are explicit workflows that the user has to invoke by name.